**Q: Writing input validation for role strings in a tool that calls the Claude Admin API. One enum enough?**

You need three lists, because the valid values depend on where the role is assigned.

| Context | Values |
| --- | --- |
| Claude Console organization | `user`, `claude_code_user`, `developer`, `billing`, `admin` |
| Claude Enterprise organization, assignable through the API | `user`, `managed` |
| Workspace | `workspace_user`, `workspace_developer`, `workspace_admin`, `workspace_billing` |

Claude Enterprise organizations (those on claude.ai) have their own set of roles, and the API can assign only those two of them, so a Console value such as `billing` shouldn't pass validation for an Enterprise assignment. Workspace roles are separate from organization roles and all carry the `workspace_` prefix. Pick the list from the organization type and from whether the target is the organization or a workspace.